When a team calls Claude through a cloud provider and wants an Anthropic program such as the Cyber Verification Program to apply there, the unit that it connects to its Anthropic organization depends on the cloud. On AWS that unit is an account, on Google Cloud it is a project, and on Microsoft Azure it is a subscription. Any of the three, once the organization proves that it administers it, is called a linked cloud account, and every kind has a defined list of Claude platforms that it covers.